**If I misspell a key in marketplace.json, will Claude Code refuse to load it?**

No. Claude Code skips keys it doesn't recognize, so a typo loads silently. `claude plugin validate` catches it with the Warning `Unknown field 'x'. Claude Code ignores it at load time.` The check covers the top level, `metadata`, each plugin entry, and an entry's `relevance`.

Three entry fields also draw a Warning when the value isn't an object. `relevance` should be an object containing topic and signals, `metadata` a free-form object, and `experimental` an object containing component declarations. Supply a string or another type, and the message reports the type it got and says the field `will be ignored at load time`.